**Q: I set `default` in my MCP elicitation schema, but one client shows empty fields. Is that client violating the protocol?**

Not necessarily. Elicitation is the Model Context Protocol mechanism by which a tool requests information on demand, and SEP-1034 (2025-07-22) sets two different expectations for how clients treat its default values. A client that supports defaults SHOULD pre-populate the form fields with them. A client that doesn't support defaults MAY ignore the `default` field entirely. An empty form from a client without default support is therefore permitted behavior under that proposal, and clients can adopt support at their own pace. The SEP is a historical record, so confirm against the current MCP specification when you need the authoritative requirement.